Priya maintains an internal research assistant built on the Claude Agent SDK. The backend team runs it in Python and the tooling team runs a TypeScript port, and she wants one dashboard that shows both fine-grained token counts and an overall spend figure for each run. She worried that the two languages would measure different things.

They don't. The TypeScript and Python Agent SDKs share one underlying cost model and report at the same granularity. Each assistant message carries token counts for its step, and the result message carries a cumulative estimated cost, `total_cost_usd`, along with a per-model cost breakdown. Only the field names and the nesting of per-step usage differ: TypeScript uses `message.message.usage` and `modelUsage`, while Python uses `message.usage` and `model_usage`. Priya can map both into one schema, and she should label the cost columns as client-side estimates, because they are not authoritative billing data.